Lowercase letters, digits and hyphens are the only characters allowed when naming service accounts, federation issuers and federation rules for Workload Identity Federation (WIF) in the Claude Admin API. At least 1 character is needed and 255 is the maximum. Two resources of the same type in one organization cannot share a name. The character constraint on resource names is the regular expression `^[a-z0-9-]+$`.